**Code review: network settings for a self-hosted Claude Managed Agents server**

The author wants sandboxes to call `https://api.example.com` with a bearer credential through the egress gateway (the proxy between sandboxes and public hosts), and wants agents to read large results from an internal MCP server. The excerpt omits the gateway's required key, certificate and proxy address settings.

```yaml
egress:
  gateway_enabled: true
  allowed_hostnames:
    - api.example.com:8443
  swap_header_names:
    - X-Api-Key
mcp:
  allowed_hostnames:
    - wiki.internal.example.com
  max_result_bytes: 16777216
```

**`egress.allowed_hostnames`.** An entry with a port admits that port and nothing else, so this one blocks calls to `https://api.example.com` on 443. Writing `api.example.com` with no port allows 443 for `https` URLs and 80 for `http` URLs. Entries are exact public hostnames.

**`egress.swap_header_names`.** This lists the request headers where the gateway may insert a credential's value. Supplying a list discards the default, `Authorization`, so the bearer credential has nowhere to go. Add `Authorization` beside `X-Api-Key`.

**`egress.gateway_listen` is absent.** The server opens a second listener purely for the gateway, and with no value it uses `:8410` on all interfaces. If that is wider than intended, set an address in the file. The matching variable is `CMA_EGRESS__GATEWAY_LISTEN`.

**`mcp.private_hostnames` is absent.** The wiki resolves to a private address, so it belongs in this list, whose entries are drawn from `mcp.allowed_hostnames`. It has to be written in the YAML file because no environment variable exists for it.

**`mcp.max_result_bytes`.** The value of 16 MiB doesn't achieve the goal, since responses above 8 MiB are refused whatever the setting says. Remove the line to get the default `8388608`. Smaller values, down to `1024`, make the server drop whatever part of a tool result exceeds the cap.